`created_by_actor_id` is a field of the Claude API's `FederationRuleWorkspace` object, which represents a workload identity federation rule enabled for a workspace. The field holds the tagged ID of the actor that enabled the workspace for the rule, in the form `user_...` or `svac_...`. Its type is string or null, and it is null when the actor is not known.